**Is Enterprise Frontier Safeguards HIPAA-eligible? I'd have guessed zero retention makes it a safe place for health data under a BAA.**

It is not. Enterprise Frontier Safeguards (EFS), Anthropic's beta Zero Data Retention offering for eligible organizations using Claude's most capable models, is not a HIPAA-eligible service. A Business Associate Agreement (BAA) that you hold with Anthropic does not cover it either.

The rule that follows is direct: do not send protected health information (PHI) to any workspace that uses EFS. That holds even though Anthropic doesn't retain prompts and responses under EFS and the encrypted data is written to a bucket you own.